**Personal habits in a repository shared with others**

Oliver contributes to an open-source library. He likes Claude to write commit messages in a particular style, but the preference is his alone and doesn't belong in the project's repository. His local `~/.claude/CLAUDE.md` doesn't reach Claude Code cloud sessions, since it lives on his machine.

In an Anthropic-hosted environment, a setup script solves this. It runs before Claude starts working and can write `~/.claude/CLAUDE.md`, which Claude Code loads as user instructions in the session:

```bash
#!/bin/bash
mkdir -p ~/.claude
cat > ~/.claude/CLAUDE.md <<'EOF'
Use conventional commit messages.
EOF
```

Oliver puts the script on one of his own environments, not a shared one. In his next cloud session he runs `/context` and looks for `/root/.claude/CLAUDE.md` under **Memory files**.